**Finding the types behind `$.telemetry`**

A developer reading the mods in the anthropics/claude-code repository who wants to know where the `telemetry` mod declares `$.telemetry` has one file to open. The same file is where the types `Telemetry`, `TelemetryLogEntry` and `TelemetryMarkEntry` are exported, along with the rest of the noun's types. Mods are Claude Code plugins driven by a hooks module, and each mod that adds a noun (a member of `$`) keeps its types in a declaration file called a noun contract. For the `telemetry` mod, that contract is `telemetry/types/index.d.ts`.